**Runbook: catching up on missed organization webhook events**

Organization webhooks (beta, Claude API) can lose events silently. Dropped events, disabled endpoints and events skipped for a disabled endpoint all happen without Anthropic telling you. This runbook reads the current state of your resources directly.

*When to run it*

- At a regular interval, for example daily.
- When event types are first added to an endpoint.
- Once your endpoint recovers from an outage.
- After an endpoint is turned back on.

*Step 1: the endpoint.* Confirm that its `state` is `enabled`. Then carry out whichever of the following steps match the event groups you use.

*Step 2: user profiles.* List your profiles by enforcement status. A profile that is absent from those lists has no open enforcement action. Delivery of user profile events is not live, so Anthropic does not send them.

*Step 3: customer-managed encryption keys.* List the keys and validate them one by one. Where validation returns `success` and no event arrived for that key, you are done with it, unless Messages API requests are failing.

*Step 4: customer-owned storage.* List your buckets and examine each one that Anthropic's daily check covers.

| Finding | Action |
| --- | --- |
| `status.healthy` is `false` | Respond as you would to a storage event: tell your Anthropic account team at once (one time per failure), work through the steps for a bucket that stops working, and get the bucket again about a day after `status.last_checked_at` |
| `status.last_checked_at` is over 2 days old | Tell your Anthropic account team |

The `status.healthy` field reports the latest check that reached a result, and `status.last_checked_at` gives the time of that check.